During a debugging session in Claude Code, a pull request review checklist has no reason to occupy the context window. You can keep it out until the moment you request a review by writing it as a skill. Initially Claude sees just two things about the skill, its name and its description, and the checklist itself is brought in on demand.